**What comes back once a minute's 600 requests are spent**

Once the keys sharing a budget have sent over 600 calls to `/v1/compliance/*` inside one minute, the Claude Compliance API refuses with status 429 and this body:

```json
{
  "error": {
    "type": "rate_limit_error",
    "message": "Compliance API rate limit of 600 requests per minute per parent organization has been exceeded. Retry after the time indicated by the retry-after header. Quote the request-id response header when contacting Anthropic support."
  }
}
```

Sample headers alongside it are `retry-after: 25`, `anthropic-ratelimit-requests-limit: 600` and `anthropic-ratelimit-requests-remaining: 0`. Log the `request-id` header so that it is available for a support case. In code, recognize this failure by the 429 status and the type `rate_limit_error`, since message wording might change.